Resumption in the Claude API's beta Messages API has a parameter type with an enabled form and a disabled form. The enabled form is `BetaResumptionEnabled` and the disabled form is `BetaResumptionDisabled`, with no third option in the union. A value that may be either of the two has the type `BetaResumptionParam`.